`COMPOSE_FILE=docker-compose.yml:docker-compose.oidc.yml` selects the version of the self-hosted Claude Managed Agents Compose stack that includes the mock sign-in provider. Port 8080 on your machine must be free. In the terminal used for `docker compose`, run:

```bash
export COMPOSE_FILE=docker-compose.yml:docker-compose.oidc.yml
docker compose up --build -d
```

The `export` applies to that terminal alone, so repeat it in each new terminal you open for `docker compose`. The provider hands an administrator's token to anyone who reaches it, which limits it to throwaway data.